Mei's desktop app shows a sidebar of the folders that an agent session includes. Folders get added either by a person typing a command or by her own program, and she wants a different icon for each route.

The Claude Agent SDK for TypeScript reports both through the `DirectoryAdded` hook event. A callback receives `DirectoryAddedHookInput`, whose `directory` field is the absolute path of the added directory, so she has no relative path to resolve. The `source` field tells the routes apart. It is `"slash_command"` when `/add-dir` added the directory, and `"register_repo_root"` when the SDK control request did.

```typescript
function sidebarEntry(input: DirectoryAddedHookInput) {
  const byCommand = input.source === "slash_command";
  return { path: input.directory, icon: byCommand ? "person" : "app" };
}
```

Both fields are required, and `source` has no third value.